**Users of my Claude API client library say they can't choose `"drop_block"` or see dropped thinking. What did I get wrong?**

Check your options schema first: one that rejects unknown keys stops callers from choosing `"drop_block"`. A library, proxy or gateway should forward the caller's `anthropic-beta` values and `thinking.block_binding` unchanged, and return `input_transformations`, the response field that reports drops. Preserved thinking requires the conversation before a replayed thinking block to stay unchanged, so anything your layer rewrites is a history edit that users can neither see nor fix. Don't hide the preserved-thinking 400 either. If your code catches it, strips thinking and retries on the caller's behalf, log that it did.